**Using No restriction to block all but a few people**

No restriction is the organization-level Mobile app restriction option to keep when an Enterprise organization wants Claude Mobile apps blocked for everyone except a few people. The block then comes from a custom role: give the role a restriction and assign it to a group containing everyone else. Finish by changing each of those people's role to Custom on the Members page.